Reviewing a team's attendance, its goals and the manager's reportees (the employees reporting to that manager) is the work that the Darwinbox plugin's Claude marketplace listing describes for managers. Claude reaches this information in the Darwinbox HR platform through Darwinbox's MCP server, which acts as the signed-in manager rather than with broader access of its own.